A paid plan is not required to start calling Zoom's endpoints, because Free tier accounts get API access, although at lower rate limits. Beyond the account, a developer registers an app on the Zoom App Marketplace, obtains User OAuth or Server-to-Server OAuth credentials, and holds the scopes that the target endpoints call for. The Zoom plugin's `build-zoom-rest-api-app` skill, in anthropics/knowledge-work-plugins, sets these out as the prerequisites of the Zoom REST API.